**What still passes Claude Code's model allowlist under exact matching**

The dated model ID `claude-opus-4-5-20251101` remains selectable in Claude Code when the `availableModels` allowlist contains `"claude-opus-4-5"`, even under the strict matching mode. An alias like `"opus"` keeps covering its entire family in that mode too, except when a second entry names a model from the same family. The mode in question is `"exact"`, a value of `availableModelsMatch`, which Claude Code v2.1.283 or newer reads from managed settings alone.

```json
{
  "availableModels": ["opus"],
  "availableModelsMatch": "exact"
}
```

That configuration leaves every Opus model permitted.